**Trimming a Claude API prompt**

Trimming means removing the parts of a Claude API prompt that the task doesn't use, so the model has fewer input tokens to process. It covers images as well as text: resize each image to the resolution the task needs, because a larger image costs more tokens and takes longer to process. Like other ways of sending fewer tokens, trimming can lead to an extra call or more tokens downstream, so check the result with an eval.